**Is there a one-liner to generate the Claude `ui.domain` value for my MCP App?**

Yes, with Node. Run this command after replacing `https://example.com/mcp` with your MCP server's URL:

```shell
node -e 'const yourServerUrl = "https://example.com/mcp"; console.log(require("crypto").createHash("sha256").update(yourServerUrl).digest("hex").slice(0,32) + ".claudemcpcontent.com")'
```

It hashes the URL with SHA-256, keeps the first 32 hex characters, and appends `.claudemcpcontent.com`. With the example URL left in place, it prints `c3d80a4ed901ee05b21755a88273b4a4.claudemcpcontent.com`. The output belongs in `Resource._meta.ui.domain`, the sandbox origin that your MCP App (interactive UI rendered by your MCP server in a Claude conversation) is served from. The result applies to Claude only, since each host defines its own format for that field.